**Reference: the tools of the Linkly connector for Claude, compared by group**

The Linkly connector, which links Claude to the Linkly link-management and analytics platform, lists 24 tools in the Claude marketplace. A tool is a named operation that the connector makes available to Claude. The tools can be sorted into five groups.

| Group | Count | Tools |
|---|---|---|
| Links | 7 | `create_link`, `get_link`, `update_link`, `delete_link`, `batchDeleteLinks`, `list_links`, `search_links` |
| Webhooks | 6 | `list_webhooks`, `subscribe_webhook`, `unsubscribe_webhook`, `list_link_webhooks`, `subscribe_link_webhook`, `unsubscribe_link_webhook` |
| Clicks and analytics | 4 | `get_analytics`, `get_analytics_by`, `get_clicks`, `export_clicks` |
| Custom domains | 4 | `create_domain`, `delete_domain`, `list_domains`, `update_domain_favicon` |
| Other | 3 | `list_workspaces`, `ping`, `test_authentication` |

Links form the largest group, and it is the only one with a batch tool. That tool, `batchDeleteLinks`, is also the only name written in camel case. Apart from the single word `ping`, every other name is lowercase with underscores.

The webhook group has a regular shape. The verbs list, subscribe and unsubscribe each occur twice, once with `link` in the tool name and once without it.

Two groups hold four tools each. All four click and analytics names begin with `get` or `export`. The custom domain group has create, delete and list tools, plus one update tool, `update_domain_favicon`.

Three tools fall outside links, clicks, domains and webhooks. They are `list_workspaces`, `ping` and `test_authentication`.